A small team making a static-site builder let Claude maintain customers' Markdown pages. Their handler knew how to read files and swap text, but it crashed the first time Claude asked to make a brand-new page, and again when Claude asked to add a paragraph at a particular line.

The handler covered only half of what Claude Platform's text editor tool can request. The tool, named `str_replace_based_edit_tool`, has four commands: `view` reads a file or lists a directory, `str_replace` swaps old text for new text, `create` makes a file, and `insert` adds text at a specific line number. Because the tool is client-side, the team's application is what executes these commands. The fix is to read the `command` value from the `input` of each `tool_use` block and provide a branch for all four.